While reviewing his hospital supplier's identity setup, an engineer named Tomás notices that the provider address stored in the Anthropic organization looks slightly different from the issuer value inside the tokens that the provider hands out. He assumes that a near match is good enough.

The Claude API demands an exact match. The stored record is a federation issuer, the `FederationIssuer` object that describes an external OIDC identity provider trusted for the RFC 7523 jwt-bearer grant. Its `issuer_url` field must match the `iss` claim of the JWT exactly.

Tomás should therefore compare the two strings directly. With an issuer such as this one:

```json
{
  "issuer_url": "https://token.actions.githubusercontent.com"
}
```

the JWT's `iss` claim has to be `https://token.actions.githubusercontent.com`, with no difference in the text.